**A smoke-test script that the filter never catches**

To verify a limited trial of prompt screening, a developer at an e-bike retailer wrote a script that sends a forbidden phrase using an API key and expects a refusal. The request succeeds each time, and the screening server records nothing.

The organization runs Inference hooks, the Claude Enterprise feature that holds requests for an allow or deny verdict from an AI security server, with **Inspect** set to **Only selected roles**. In that mode, inspection depends on which member sent the request. A request with no member behind it is not inspected. Requests made with API keys fall in this group, and so do Claude Tag conversations in Slack.

The script therefore can't exercise the trial. Have a member who is set to **Custom roles** and assigned one of the selected roles send the test phrase instead.